**Decision guide: accepting or declining a renewal with renewal-tracker**

This guide follows the path that the renewal-tracker skill, in the commercial-legal plugin of Anthropic's claude-for-legal repository, sets for Claude when a contract renewal needs a decision.

**Is this tracking or acting?** The skill counts tracking a renewal date as research. Sending a notice of non-renewal, letting an auto-renewal fire and countersigning a renewal form are consequential legal steps, since each one commits the user to another term or ends the relationship.

**Who is asking?** Before an acceptance or a decline goes ahead, Claude is to read `## Who's using this` in `~/.claude/plugins/config/claude-for-legal/commercial-legal/CLAUDE.md`. A role of Non-lawyer triggers a gate.

**Has an attorney reviewed the step?** Claude is to put this question to the non-lawyer and may not pass the gate without an explicit yes.

**What if the answer is no?** Claude is to write a one-page brief for the attorney. It covers the counterparty, the current term end and cancel-by date, the renewal price mechanism, what happens if nothing is done, alternative vendors, and three things to ask before the window closes. A user who needs to find a lawyer is directed to their professional regulator for a referral: the state bar in the US, the SRA or Bar Standards Board in England & Wales, or the Law Society in Scotland, Northern Ireland, Ireland, Canada or Australia.

**What if the deadline is already gone?** Mode 4, "the bad news report", lists agreements whose cancel-by dates passed with no recorded cancellation. Three routes remain. The team can ask for a late cancellation, which the skill says rarely works but is worth asking for. It can accept the renewal and mark next year's cancel-by date immediately. It can also check the agreement for other termination rights, such as termination for convenience or for cause.